**Returning a remote yes or no to Claude Code**

After a remote user answers a relayed approval prompt, the channel's MCP server reports the decision for that single tool call, with no effect on later ones. Setting `behavior` to `'deny'` rejects the call, while `'allow'` lets it go ahead, and `request_id` repeats the ID from the original request. The method that carries these two fields is `notifications/claude/channel/permission`, part of the channels research preview. This TypeScript example, where `mcp` is an `@modelcontextprotocol/sdk` `Server`, sends a denial for a sample ID:

```ts
await mcp.notification({
  method: 'notifications/claude/channel/permission',
  params: { request_id: 'abcde', behavior: 'deny' },
})
```